# Tutorial: a synchronous-only workspace on Claude Platform on AWS, in three layers

Some workspaces on Claude Platform on AWS handle Zero Data Retention (ZDR) data that must not persist server-side, yet still need synchronous inference through `POST /v1/messages`. AWS IAM can express this as layers of policy on the calling principal.

## Layer 1: grant access

Begin with an Allow policy. `AnthropicInferenceAccess`, a managed policy that covers synchronous and batch inference, is one option. A custom policy that allows synchronous inference on a single workspace is another. This layer cannot be skipped, because the next one consists of a Deny alone. A principal that held only that Deny would have no permissions at all, including for synchronous calls.

## Layer 2: block batch creation and file upload

Attach the feature-lockdown policy, substituting your own workspace ARN:

```json
{
  "Version": "2012-10-17",
  "Statement": [
    {
      "Effect": "Deny",
      "Action": [
        "aws-external-anthropic:CreateBatchInference",
        "aws-external-anthropic:CreateFile"
      ],
      "Resource": "arn:aws:aws-external-anthropic:us-west-2:123456789012:workspace/wrkspc_01AbCdEf23GhIj"
    }
  ]
}
```

The principal can no longer start a batch or upload a file in that workspace. Synchronous inference granted by layer 1 stays available, and other workspaces are outside the scope of this Deny. The block applies to creation only.

## Layer 3 (optional): complete the lockdown

If the workspace must never hold files or batches, extend the `Action` list with seven more entries, each written with the `aws-external-anthropic:` prefix.

| Resource | Additional actions to deny |
| --- | --- |
| Files | `GetFile`, `ListFiles`, `DeleteFile` |
| Batches | `GetBatchInference`, `ListBatchInferences`, `CancelBatchInference`, `DeleteBatchInference` |

Until these are added, the layer 2 policy does not deny them.